Support agents at Hana's company complain that one question can trigger lookup after lookup with no answer in sight. Her MCP server keeps running tools for as long as the client's model requests them.

The server uses the tool loop of Model Context Protocol sampling: it runs requested tools, sends the results in a new `sampling/createMessage` request, and repeats. A server might cap the maximum number of iterations. On the last one it can, for example, include this in the request params to force a final result from the LLM:

```json
{"toolChoice": {"mode": "none"}}
```

Hana counts the rounds, picks her own limit, and sets that mode on the final request. Tool-enabled requests go only to clients that declared `sampling.tools`. Since protocol version `2026-07-28` deprecates sampling, new implementations SHOULD NOT adopt it, and existing ones SHOULD migrate to LLM provider APIs directly.